**Route keys as subdomains of the tunnel domain**

Each key under `gateway.config.routes` in the Anthropic Helm chart for MCP tunnels (a Claude Platform research preview) supplies the `<route>` part of the URL `https://<route>.<your-tunnel-domain>/<path>`. The `<path>` part is whatever the upstream MCP server serves at. Putting this URL in a Managed Agent session or a Messages API request tests the deployment end to end from Anthropic's side. The sample `hello-mcp` server uses the route below, so its address is `https://echo.<your-tunnel-domain>/mcp`.

```yaml
gateway:
  config:
    routes:
      echo: http://hello-mcp:9000
```